An agency migrates legacy web apps with a Claude Sonnet 5.5 coding agent on long jobs. The team turned down how hard the model works, the bill fell, and more migrations began failing their test suites.

On long-horizon coding, the `effort` parameter (how much thinking, tool calling, and self-verification the model does) is a real tradeoff. Claude Sonnet 5.5 at `medium` scored about 7 points lower than at its default, `high`, on Anthropic's SWE-bench Pro subset, for about 59% of the cost per task (2 runs each). On an internal agentic-coding benchmark it scored 62.7% compared with 77.8% (1 attempt per task).

Re-running failures at higher effort turns the tradeoff back into a saving. The agency runs every job at the lower level and repeats only failed jobs at `high`. This needs a failure signal, here the test suites, and each first-pass failure takes two runs' worth of wall-clock time.